**Doesn't an Anthropic SDK pick up the newest Claude API version automatically?** I figured that since `2026-10-21` exists, my app must already be using it without my touching anything.

It doesn't work that way. An Anthropic SDK sends requests with the Claude API version that was current when that SDK's major version was released. An older major version therefore isn't on `2026-10-21`. To get there, upgrade to the first SDK major version that uses it, which differs by language: for example, 2.0.0 of the Python `anthropic` package, 1.0.0 of the TypeScript `@anthropic-ai/sdk` package, or 3.0.0 of `com.anthropic:anthropic-java`.

One exception applies on Amazon Bedrock: if you call a model numbered 4.6 or lower there, stay on your current SDK version, because Bedrock offers `2026-10-21` only for Claude 4.7 and later models.